### How many tokens each skill adds to the skill listing

A skill's token count in a context report can be lower than its full frontmatter would suggest, because the count reflects the listing entry that Claude Code really sends, which can be shorter. TypeScript Agent SDK applications get this breakdown, covering each skill included in the listing, by calling `getContextUsage()` and reading `skills.skillFrontmatter`.

```typescript
// q is the Query object that query() returned
const { skills } = await q.getContextUsage();
skills?.skillFrontmatter.forEach((s) => console.log(s.name, s.source, s.tokens));
```